No step for generating an Anthropic API key appears when a developer onboards to Claude Models on Google Cloud (Anthropic managed). Key creation is unavailable in the Claude Console for the organization that this platform uses, and requests prove their identity with a Google access token instead. A raw HTTP request sends it as `Authorization: Bearer <Google access token>` and omits `x-api-key`. Code built on the platform's beta SDK clients leaves the token to the client, which gets it through Application Default Credentials.